**Q: Where do I get per-case scores for my own Claude hillclimb results page? Also, one of our machines has no JavaScript runtime installed.**

Read them from `trajectory/scores.tsv`. The hillclimb report builder, which generates `report.html`, writes that file, so run the builder before you build your page. Using its scores helps your page match `report.html`.

The builder needs `node` or `bun` to run. On the machine that has neither, fall back to `results.jsonl` and calculate the per-case scores yourself, using the same method as the builder. For means, that method averages each case over its reps (repeated attempts) with an ok status, and then averages across cases. In either situation the scores are computed from files and never entered by hand.